# Worked example: a Go developer's first day with a coordinator agent on Amazon Bedrock

A developer is building a coordinator and a subagent with Claude Managed Agents, in beta on Amazon Bedrock, using the Go SDK. Four issues come up.

**Locating the resources.** In Go, the Amazon Bedrock resources are `client.Beta.Bedrock.Agents`, `client.Beta.Bedrock.Sessions` and `client.Beta.Bedrock.MemoryStores`. A Java teammate has a similar path: `client.beta().bedrock().agents()`, `.sessions()` and `.memoryStores()`. Snippets in C# (`client.Beta.Agents`) or PHP (`$client->beta->agents`) have no Bedrock step, so their paths need adjusting for Go.

**Getting credentials.** The client can't get the credentials of the developer's IAM role. She upgrades to the latest SDK first. The problem remains, so she uses AWS CLI version 2 to load the credentials of her profile, replacing `my-profile` with its name:

```bash
eval "$(aws configure export-credentials --profile my-profile --format env)"
```

The exported values now outrank `AWS_PROFILE` in this shell. Once they expire, she reruns the command and restarts the Go program.

**Writing two policies.** The role that signs her requests and the role that the session runs as call for different permissions. She takes both sets from AWS's guide to Claude Managed Agents, noting that the feature has its own `bedrock:` IAM actions.

**Placing the subagent's permissions.** She had planned to grant extra permissions to the role on the subagent's own agent. That role isn't used in a coordinator's session, where subagents run as the session's role. She adds the permissions to the session's role instead.